# What belongs on the agent object in Claude Managed Agents

Claude Managed Agents, a beta feature of the Claude API, separates configuration from execution. An *agent* is a persisted, versioned configuration holding the model, system prompt, tools, MCP servers and skills. A *session* is one run that references an agent. The order is fixed: the agent must exist before any session can be started, so `POST /v1/agents` comes first and `POST /v1/sessions` follows on every run.

Changing an agent's behavior calls for an update with `POST /v1/agents/{id}`, not a second create. An update that changes the agent produces a new immutable version. Running sessions stay on the version they were pinned to, and new sessions pick up the latest unless they pin one explicitly.

Two further settings live on the agent. The first is `model.inference_geo`, the data residency control that fixes where model inference runs. A single session can override it. The second is multiagent coordination, which lets the agent work with subagents:

```
multiagent: {type: "multiagent_20261001", subagents: {...}, workflows: {type: "enabled"}}
```

Here `{...}` stands for the subagent definitions. This setting is paired with a line in the system prompt that says when to start a workflow run. Coordinated work involves session threads and tool confirmations that are cross-posted.

Because an agent is long-lived, it suits version control. The `ant` command-line tool's `ant apply` command syncs agents, environments and skills from files and records the agent ID in `claude-lock.json`. For an agent managed this way, edit its file and run `ant apply` again. An update made outside the files makes the next `ant apply` refuse to run.